Organization topology, in Claude Enterprise, means how many organizations a company runs. It is counted among the four rollout settings that are hard to undo. The difficulty lies in changing it afterward: merging organizations or splitting them later means re-provisioning every affected member. The choice is part of Structure & Identity, the first of the five rollout decisions.